Why does the assistant want sign-off on a plain schedule when the pictures are what matter? Dev, who owns a bike repair shop, asks this while waiting to see his graphics.

The answer is cost. In Anthropic's small-business plugin, the social-content-engine skill's gotchas file points out that generating 10+ Canva designs takes API calls, time and the owner's attention. All of that work is discarded if the calendar has the wrong dates, lists the wrong channels, or the owner changes their mind about a theme. The file describes the calendar checkpoint, where the owner approves the content calendar before any design is made, as "the cheapest place to catch misalignment." If Dev wants a different channel or theme, he should say so while the calendar table is on screen, since nothing has been generated yet.